**Files copied to an added MCP tunnel host**

`docker-compose.yaml`, `config/`, `data/tls.crt` and `data/tls.key` are the four items that a Docker Compose host receives when it is added to a Claude Enterprise MCP tunnel. They come from the first host, the one set up first. After copying, give both TLS files owner `65532` and mode `0600`, and delete any transfer copy.